One path, `/v1/environments/{environment_id}/work/{work_id}`, shows how Claude Models on Google Cloud (Anthropic managed) separates reading work from handling it. A GET there needs `environments.get`, as do GET requests to the environment's `/work` and `/work/stats`. A POST to that path needs another Google Cloud IAM permission, which also governs `GET /v1/environments/{environment_id}/work/poll` and POST requests to the item's `/ack`, `/heartbeat` and `/stop`. It is not `environments.update`. It is `environments.processWork`, included in the Admin and User roles and missing from Viewer.